The "Understand code" template in the Claude Code communications kit is a prompt for learning how part of a codebase works. It asks Claude Code, Anthropic's coding agent, for two things in order: a walkthrough of a module and then the location of its entry point. The developer replaces [module] with the real module name:

```
walk me through how [module] works, then tell me where the entry point is
```